A seller who wants to research a company, get ready for a call, look over pipeline, or draft a CRM (customer relationship management) update can do each of these with one Claude plugin. Anthropic presented it among its enterprise announcements under the headline "Bringing Salesforce into Claude," and the plugin's name is Salesforce in Claude.